A capacity-planning spreadsheet for a malware-report summarizer already has a finished column for Claude Fable 5.1. The organization has now been verified by Anthropic, and a developer adds an empty column for Claude Mythos 5.1, expecting to research every limit and price from scratch.

That research is unnecessary, because Claude Mythos 5.1 is the same model as Claude Fable 5.1, offered to verified organizations. Specifications and pricing match, so both columns hold these values:

- Context window: 1M tokens
- Max output: 128K tokens
- Input: $10 per million tokens
- Output: $50 per million tokens

The spreadsheet still needs a row for access. Claude Mythos 5.1 can be used only by organizations verified through Anthropic's verification programs, such as the Cyber Verification Program. Its Claude API model ID is `claude-mythos-5-1`.